**Q: Is the self-hosted Agent Proxy for Claude Code something Anthropic hosts for us?**

No. Your organization runs the self-hosted Agent Proxy for Claude Code in its own network. The proxy is a Linux program, and its place is between your self-hosted Claude Code sessions and the services that those sessions call, such as your internal APIs and tools. Anthropic's servers still play a part: the proxy checks each request with them before adding your credentials to the requests that are allowed, and some session data reaches Anthropic. Anthropic announced the proxy in beta on December 18, 2026, for eligible Team and Enterprise organizations.